**`"required"` for plugins in `org-plugins/`**

`"required"` is the strictest value of `installationPreference`, the field in `.claude-plugin/plugin.json` that controls installation of a plugin in the system-wide `org-plugins/` directory of Claude Desktop on 3P. It has three effects. The plugin installs automatically, the **Uninstall** option is hidden, and a user's copy that gets removed is reinstalled at the next sync. A sync happens when Claude Desktop launches or when a session starts.

```json
"installationPreference": "required"
```